**Q: Code execution tool error codes, Claude beta Messages API. What's the full list?**

The type is `BetaCodeExecutionToolResultErrorCode`, and it allows exactly four string values:

- `"invalid_tool_input"`
- `"unavailable"`
- `"too_many_requests"`
- `"execution_time_exceeded"`

All four are lowercase, with underscores between words, and code that compares against them should match those spellings. A switch statement with one branch for each of these values covers every code that the type defines. Note that the time-related value is spelled `"execution_time_exceeded"`, so a check for a string such as "timeout" matches nothing in this type.